**Why one status code can mean two things in the Safety Cases API**

The Safety Cases API uses the 400 and 503 codes for more than one situation, so a diagnosis starts with how far the error reaches. The important distinction is between requests in general and message reads, which are requests to read a flagged message.

A 400 on every request points to basic setup. Two conditions must both hold: the Compliance API is turned on, and each request includes the `anthropic-version` header.

A 400 on a message read can instead point to encryption or storage, and the value of `error.details.error_code` identifies which:

| `error_code` | What refused the read |
|---|---|
| `cmek_key_disabled` | Your customer-managed key |
| `storage_bucket_unreadable` | Your bucket |
| `customer_storage_refusal_unattributed` | The key or the bucket; Anthropic can't tell which, so inspect both |

Repair the cause and send the read again. An error that survives the repair goes to your Anthropic account team.

The 503 code divides by duration. The first response to a 503, as to a 429, is to retry the request later. On Claude Platform on AWS and on Claude Models on Google Cloud (Anthropic managed), message reads also have a rate limit to stay within.

A 503 that returns again and again for a message read needs more than patience. Check the workspace's customer-managed key, if the workspace has one. On Claude Platform on AWS there is a further explanation: a message sent before the workspace began using its safety data bucket can go on returning 503. When the message stays unreadable, investigate it by another route.